A team that would prefer to change a setting and leave its system prompt untouched can still get the most accurate structured JSON answers from Claude Sonnet 5.5 on jobs like applying a rule or ranking items. The team should expect more output tokens than `high` effort consumes, and the request must use adaptive thinking. In return, the "think first" instruction can be left out entirely. The Claude API setting that does this is `xhigh` effort.